**A setting to consider before a complicated deck**

Lucía is a freelance marketing consultant preparing a proposal that has to move from a client's problems to her plan, her fees and a timeline. The job has many steps, and she wonders whether anything in Claude should be changed before she sends her request.

For more complex, multi-step tasks like this, Claude offers an optional adjustment. She can raise the effort level, a setting in the model menu. Alternatively, she can turn on thinking if her selected model has that toggle. Either way, the purpose is for Claude to consider sophisticated layouts and the narrative structure that runs throughout the slides.

Neither setting is required to create a deck. Lucía opens the model menu, picks a higher effort level, and then describes the slides and design that she wants.